**My Claude Code cloud session is paused with a card from an MCP server. How do I deal with it so Claude keeps going?**

The card is an elicitation request, meaning the server needs something from you, such as a value or a sign-in. When it appears at claude.ai/code or in the Desktop app's **Code** tab, respond on the card itself.

For a form-mode request, complete the fields and click **Submit**. For a URL-mode request, click **Open link**, finish the flow that opens, then return to the card and click **I'm done, continue**. If you'd rather refuse the request, click **Decline**. Claude picks the task back up once the server responds.